Starting a Claude Managed Agents session calls for an agent ID and an environment ID. With the beta Anthropic Terraform provider, these are the `id` attributes of the two resources, here labeled `sandbox` and `assistant`:

```hcl
output "environment_id" {
  value = anthropic_beta_environment.sandbox.id
}

output "agent_id" {
  value = anthropic_beta_agent.assistant.id
}
```

The agent also has versions, because each applied change publishes a new one on the server. For pinning to a specific version, `anthropic_beta_agent` exports an attribute named `version`.